No alert email has arrived and the Claude Console status looks fine, so is the bucket healthy? Not necessarily, for an Amazon S3 bucket serving as customer-owned storage in the Enterprise Frontier Safeguards (EFS) beta. Neither signal is enough to catch a failure. An absence of new data can also be harmless if you picked the storage destination within the past few hours, because the switch may still be pending. The check to run is to generate traffic and look for fresh objects under `slab/` or `safeguards-data/slab/`.